Renata runs strategy for a mid-sized software company and has a board meeting coming up. She wants technology market figures she can discuss inside Claude, and she needs to show the directors where each number came from.

IDC Quanta is a plugin listed in the Claude marketplace that fits this need. It brings two things into Claude: IDC market intelligence, such as market size and vendor rankings, and technology sourcing, meaning help with choosing a technology to buy. According to its listing, the plugin is grounded in live IDC data and cites its sources, which gives Renata references to point to.

One condition applies: IDC Quanta requires an IDC subscription. If her company holds one, she can open the listing at claude.com/marketplace/plugins/idc-quanta and select "Add to Claude."